**Anthropic-held OAuth client credentials**

Anthropic-held client credentials are a connector's OAuth client ID and secret, entered in the Authentication step of the Claude Connectors Directory developer portal so that Anthropic holds the OAuth client. They can't be used if the author chose **URL pattern** in the Connection step. The other option for servers whose users connect to different URLs, **Multiple URLs**, has its own restriction: a custom connection can't be used with it.